**Q: I keep seeing agent skills described as an "open standard." Why does Vercel's Andrew Qu care whether it's open or not?**

Qu, Vercel's Chief of Software, built the skills.sh registry on Anthropic's open Skills spec, and he values that anyone can contribute and that the best ideas win. He argues that when people can submit ideas, rather than everything being closed to a single-threaded roadmap, you get new and more ergonomic ways of doing things. His example is URL-based web discovery of skills, a spec published by someone at Cloudflare that he implemented in his `npx skills` installer. Had that person been unable to share the idea, and had Qu not seen it, he says that pattern would never have existed.